When a request deletes a Skill through the Claude API, it can send a version value such as `2026-10-21` and a workspace ID as HTTP headers. Neither header is marked as required, and both are strings. The Delete Skill endpoint (`DELETE /v1/skills/{skill_id}`) accepts the version under the header name `anthropic-version` and the workspace ID under the header name `anthropic-workspace-id`.